Before launch, a tech lead reviewing a new Zoom integration asks for a checklist of habits that keep the app from being turned away for making too many calls. The Zoom plugin in Anthropic's knowledge-work-plugins repository has a REST API rate-limits reference that lists five best practices for staying within Zoom API rate limits:

1. **Cache GET responses**; the example keeps them for 1 minute.
2. **Use webhooks instead of polling**, since polling uses API quota.
3. **Batch operations** by using list endpoints with pagination in place of individual fetches.
4. **Use QSS for quality data**; QSS is the push-based way to receive Quality of Service telemetry.
5. **Distribute requests over time**, for example 100 ms apart, because a burst may hit the rate limit.

The lead can read the code against each of the five and look for repeated reads, timers that poll, one-by-one fetches and bursts.